Shooting wrapped early, so a film crew's scheduling assistant no longer needs the helper that is still waiting for a producer to approve a van booking. The developer wants that helper filed away and wonders whether the open request must be cancelled first.

It doesn't. In a Claude Managed Agents (beta) multiagent session, every helper runs in its own thread, and archiving requires that thread to be idle. A thread in `requires_action`, meaning parked on a pending tool call such as this approval, already qualifies. Archive it directly, with no `user.interrupt` beforehand.

The check before archiving comes down to three cases:

- **Running:** send `user.interrupt` with the thread's `session_thread_id`, then archive once it is idle.
- **Idle, including `requires_action`:** archive right away.
- **Part of a workflow run (dynamic workflows) that is still open:** archiving isn't possible yet.